Thirty thousand input tokens as the trigger, three tool uses to keep, and five thousand input tokens as the least amount to clear make up one sample setup for removing old tool results from a Claude API conversation. In the Anthropic Go SDK the values map to `BetaInputTokensTriggerParam` (wrapped in the `Trigger` union), `BetaToolUsesKeepParam` and `BetaInputTokensClearAtLeastParam`. The feature is in beta under `context-management-2025-06-27`, and the edit in `ContextManagement.Edits` that holds all three values is `anthropic.BetaClearToolUses20250919EditParam`.

```go
{OfClearToolUses20250919: &anthropic.BetaClearToolUses20250919EditParam{
    Trigger: anthropic.BetaClearToolUses20250919EditTriggerUnionParam{
        OfInputTokens: &anthropic.BetaInputTokensTriggerParam{Value: 30000},
    },
    Keep:         anthropic.BetaToolUsesKeepParam{Value: 3},
    ClearAtLeast: anthropic.BetaInputTokensClearAtLeastParam{Value: 5000},
}},
```